A small team ships a trivia bot whose server sends requests to Claude with an API key. Players report an odd answer from last week, the team kept no request logs, and a developer hopes to download the exchange from Anthropic.

The Compliance API will not supply it. Its chat, message, file and session endpoints serve Claude Enterprise content only. For Claude Console workloads, and for Claude API workloads authenticated with an API key, the Compliance API exposes administrative and resource events through the Activity Feed, its log of who did what and when. Prompt text and model responses from those workloads are not exposed. The single exception is a flagged message that the Safety Cases API returns.

For future bug reports, the trivia bot's server has to keep its own record of prompts and replies.